**Q: I've added tool search and deferred my tools. Who does what from there, Claude or the API?**

They alternate across four steps. With the tool search tool on Claude Platform (Claude 4.5 and later models), the sequence after setup runs like this:

1. Claude needs tools beyond those in its context, so it searches with the tool search tool.
2. The API runs that search and returns the matches as `tool_reference` blocks, which point to tools in your catalog.
3. The API expands those references into full tool definitions automatically.
4. Claude selects from the discovered tools and calls them.

Steps one and four belong to Claude, and steps two and three belong to the API. Your code doesn't have to expand the references.